**Q: Presets don't include every two hours. Does Claude Code's cloud scheduler take cron? What about every 15 minutes?**

Cron is accepted, but every 15 minutes is not. Claude Code cloud scheduled tasks (formerly routines, in research preview) reject any expression that runs more often than once per hour.

For a cadence the presets lack, create the task first, then open its edit dialog on the web, select **Custom**, and enter a cron expression. Every two hours is:

```text
0 */2 * * *
```

To set the expression from the Claude Code CLI instead, run `/schedule update`.